Between patients, a veterinary clinic manager named Dale has a few minutes to describe a helper he wants built for appointment reminders. A long questionnaire would make him close the window.

What Dale wants is a skill, a self-contained package that gives Claude specialized knowledge and workflows. The skill-creator guide, a reference file in the plugin-dev plugin of anthropics/claude-plugins-official, addresses this pacing in Step 1, where concrete usage examples are gathered. It tells Claude to avoid asking too many questions in a single message, so as not to overwhelm users. The instruction is to start with the most important questions and follow up as needed.

The guide also says when to stop: Step 1 concludes when there is a clear sense of the functionality the skill should support. Once Dale's answers make that clear, the work moves to Step 2, planning the reusable contents.